Three people at a publishing house want Claude API traces in their own dashboards. The platform lead wants everything. The audiobook team wants only its own workspace. The operations analyst wants everything but a noisy experiments workspace.

Each of them can have a telemetry destination, an OpenTelemetry endpoint registered with `POST /v1/organizations/telemetry_destinations`, and its required `workspaces` parameter sets the coverage through `type`.

For the platform lead, `all` covers every workspace of the organization and takes no `workspace_ids`:

```json
{"workspaces": {"type": "all"}}
```

For the audiobook team, `include` covers only the listed workspaces:

```json
{"workspaces": {"type": "include", "workspace_ids": ["wrkspc_..."]}}
```

For the analyst, `exclude` covers every workspace except the listed ones:

```json
{"workspaces": {"type": "exclude", "workspace_ids": ["wrkspc_..."]}}
```

A workspace's spans go to every enabled destination that covers it, so these three destinations can overlap.